**Q: My nf-core/rnaseq job just finished and I'm staring at the results folder. What's in there?**

The nextflow-development skill in Anthropic's Bio-Research plugin lays out the results directory of nf-core/rnaseq 3.22.2 as three folders.

The first, `star_salmon/`, holds `salmon.merged.gene_counts.tsv` (raw counts for DESeq2), `salmon.merged.gene_tpm.tsv` (TPM values) and the alignments as `*.bam` files. The second, `multiqc/`, contains `multiqc_report.html`, which is the quality-control (QC) summary. The third folder is `pipeline_info/`. With `--outdir results`, the path to the QC summary is `results/multiqc/multiqc_report.html`.